**Q: First time trying to test my Claude Code plugin. I ran `claude plugin eval` and got "No eval cases found". Did I miss a step?**

Possibly. An eval case is a realistic prompt plus pass/fail checks called graders, and a suite of them lives in an `evals/` directory inside the plugin. The message has two causes. Either no `<case>/prompt.md` or `<case>/case.yaml` exists beneath the eval directory in effect, or your `--case` and `--tag` filters matched no case.

If you already have cases, run the command from the plugin root and check any filters you passed. If you haven't written a suite yet, generate one:

```bash
claude plugin eval init
```

It asks about your plugin, proposes cases and graders, tries them, and writes the files. It calls the model with your credentials, so it counts against your plan's usage limits or API bill.